**Matching one audience, not a whole host**

A verifier that trusts any address on your authorization server's host is too loose for Claude Tag identity tokens, since only one exact audience value should pass. Take that value from the console by copying the **Audience** row shown when you connect an authorization server, and avoid entering it by hand. In the token itself, the value arrives as the single element of a JSON array, the `aud` claim.